**`stop_details.resumption`: the stop condition for a resumable turn**

`stop_details.resumption` is the response field that tells a client of Resumable Messages whether a paused turn can continue. Resumable Messages are a Claude API beta (header `resumption-2026-10-08`) in which one assistant turn spans several requests. The client keeps resuming while the field has the type `available` and stops once no such token is present. Stops such as `end_turn` or `tool_use` carry no `resumption` field at all. A response that can still be resumed looks like this:

```json
"stop_details": {
  "type": "max_tokens",
  "resumption": { "type": "available", "token": "Er0BCkYIBxgC..." }
}
```